A developer editing a single flow of a commerce agent needs a baseline to judge the edit against, and the previous run's failing cases supply it. The cases that fail now are read next to the ones that failed in the run before. To produce them, the commerce-evals skill in anthropics/commerce-agents, shipped with the commerce-builder plugin, has the developer run that flow's targeted set.